**Does denying the create actions for files and batches cascade to the related read and delete actions on Claude Platform on AWS?**

It doesn't cascade. A Deny on `aws-external-anthropic:CreateFile` and `aws-external-anthropic:CreateBatchInference` blocks creation and nothing more. Getting, listing and deleting files are not denied, and neither are getting, listing, canceling and deleting batches. If an Allow policy grants them, they keep working. `AnthropicInferenceAccess`, for instance, includes `Get*`, `List*`, `CancelBatchInference` and `DeleteBatchInference`.

For a complete lockdown, name each one in the Deny: `GetFile`, `ListFiles`, `DeleteFile`, `GetBatchInference`, `ListBatchInferences`, `CancelBatchInference` and `DeleteBatchInference`, each with the `aws-external-anthropic:` prefix.